**Question:** I'm stuck on a plan and my friends all just agree with me. Can Claude give me pushback or other angles, or does it only answer factual questions?

**Answer:** Claude does more than answer factual questions. You can use Anthropic's Claude as a debate partner or a brainstorming partner. Describe your plan and bounce your ideas off it, or ask it to generate different viewpoints so you can see angles your friends haven't raised. Claude can also provide recommendations when you want a suggestion, and it's good to generally converse with while you think a problem through.